Tobias, head of IT at a manufacturer, has a help desk buried in repeat questions and several software teams asking for ways to ship faster. Asked to propose a first AI trial, he is looking for concrete candidates. Anthropic's Enterprise AI Transformation Guide offers two example first pilots that match his situation.

One is an internal chatbot, which might answer common IT and support questions and reduce the burden on the help desk. The other is deploying a coding agent like Claude Code, which could accelerate software development while improving code quality across multiple business units. The guide phrases both benefits as possibilities, using "might" and "could". It gives the pair as illustrations of its suggestion to start with one or two projects that span different business functions and so show AI's versatility.